Runtime support in the Anthropic TypeScript SDK, the library that connects TypeScript and JavaScript to the Claude API, covers this list:

- Node.js 20 LTS or later, limited to versions that have not reached end of life (non-EOL)
- Deno v1.28.0 or higher
- Bun 1.0 or later
- Cloudflare Workers
- Vercel Edge Runtime
- Nitro v2.6 or greater
- Jest 28 or greater, using the `"node"` environment

Two environments are not supported at this time: React Native and the `"jsdom"` environment of Jest.